A marina's berth-management software has an agent that posts arrival notices in Slack. The developer's first idea was to paste the harbor master's Slack token into the `agents->create` call. In Claude Managed Agents (beta), an agent declares an MCP server, meaning an external tool server, with no auth. The secret goes in a vault, a store of credentials that a session attaches by ID. The PHP SDK flow has three steps: create the vault, add the credential, then list the vault in `vaultIDs`.

```php
$vault = $client->beta->vaults->create(displayName: 'Harbor master');

$credential = $client->beta->vaults->credentials->create(
    vaultID: $vault->id,
    displayName: "Harbor master's Slack",
    auth: $auth,
);

$session = $client->beta->sessions->create(
    agent: $agent->id,
    environmentID: $environment->id,
    asyncTools: ['type' => 'enabled'],
    vaultIDs: [$vault->id],
);
```

Here `$auth` is an array with `'type' => 'mcp_oauth'`, `mcp_server_url`, `access_token`, `expires_at` and `refresh`. The agent definition stays free of the token.